**A `tool_removal` block took away the wait tool earlier in my conversation. How do I restore it for my async tool results?**

Send a `tool_addition` block that references the wait tool. In the Claude Messages API, put it in a `system` message at the end of `messages`, after the last `user` message:

```json
{
  "role": "system",
  "content": [
    {
      "type": "tool_addition",
      "tool": { "type": "tool_reference", "name": "wait" }
    }
  ]
}
```

On a message thread, send the block in the continue request that sends the result. Without a thread, keep this message in `messages` on later requests too. The reference names the wait tool's entry in `tools`, so leave that entry in place. This fixes the 400 error `must leave the wait tool available after its last message` when a removal caused it.